**Claude in Chrome: what it is and who can use it**

Claude in Chrome is a browser extension that lets Claude read, click, and navigate websites alongside the person using the browser. A task can be started from three places: the side panel in Chrome, Claude Cowork, or Claude Code.

The side panel is a pane next to the open web page. From there Claude sees what the page contains and can act on it by reading, clicking, typing, navigating, and filling forms, so the user gets help without leaving the browser window. It fits jobs that come up in the middle of browsing. Someone with several tabs open can ask Claude to summarize or compare them. Someone looking at a page full of details can have those details pulled into a note, a doc, or a form. A user can also have Claude walk through a task on a site one step at a time while they watch.

Access depends on the plan and on the browser. The extension is offered on paid plans: Pro, Max, Ultra, Team, and Enterprise. It works with all public Claude models. The browser has to be Google Chrome itself. Other web browsers built on Chromium are not supported, and neither are mobile devices.

Claude interacts directly with websites on the user's behalf, and that carries risk. Anthropic has enhanced Claude in Chrome with its safety classifiers, but the extension is still risky, and Anthropic asks users to review its guidance on using Claude in Chrome safely before they start.